**We run Claude Sonnet 5.5 and reword tool descriptions mid-chat. No errors so far, so our thinking blocks must be fine, right?**

A successful response doesn't prove that. The prefix check verifies that `system`, `tools`, and earlier messages are unchanged since Claude produced each thinking block you send back, and rewording a tool fails it.

On Claude Fable 5.1, Claude Opus 5.5, Claude Sonnet 5.5, and Claude Haiku 5.5, a failing request with `prefix_mismatch_behavior` unset has two possible outcomes. In one, the API rejects it with a 400 error. In the other, there is no error: the failing blocks go to the model like any other input, you pay for them, and Claude works from reasoning about content that has changed since. Write your code for both outcomes.